**Changes pane and Default environment list in Claude Code on the web**

The Changes pane in a Claude Code on the web cloud session with several repositories names the repository and can switch it, as of Claude Code 2.1.334. Diff comments in such sessions now usually tell Claude which repository they concern. In admin settings, the same release changed the Default environment list so that environments are grouped under Anthropic-hosted and Self-hosted headings.